**Checking for twins when changing a Claude SDK**

New behavior on `create` is usually needed on the streaming, parsing, and tool-runner entry points as well, because the different ways of creating a message duplicate one another. Duplication also runs between stable and beta, covering both generated types and the hand-written helpers built on them, which is why a change on one side prompts a look at its twin. The CLAUDE.md of anthropic-sdk-typescript lists this under "Stable and beta", among the rules the Claude SDKs share.